**How low can a task budget go? My jobs are tiny, and I figured a small model like Claude Haiku 5.5 would accept 5,000 tokens.**

The floor is 20,000 tokens, and it is the same on every model that supports task budgets, Claude Haiku 5.5 included. A smaller value returns a 400 error.

Task budgets are a Messages API beta (header `task-budgets-2026-03-13`) that gives Claude an advisory token allowance for an agentic loop. The minimum applies to `task_budget.total`, which is spelled `taskBudget.total` in the Java and PHP SDKs and `TaskBudget.Total` in C# and Go. The smallest accepted setting looks like this in Python:

```python
output_config = {
    "task_budget": {"type": "tokens", "total": 20000},
}
```